Combining multiple MCP servers behind one assistant can put 200+ tools in front of Claude, and that alone is reason to stop loading every definition up front. Four other signals each point the same way without needing the rest: a count of 10 tools or higher, definitions that exceed 10k tokens, a drop in selection accuracy when new tools arrive, and a library that expands as time passes. For any of these, the Claude API feature to reach for is the tool search tool, which lets Claude discover and load tools on demand.